**Q: Ports for self-hosted Claude Managed Agents: what's open out of the box?**

One address and port. The self-hosted Claude Managed Agents server accepts API requests on `127.0.0.1:8400` by default, and only the same machine can reach that address. To use a different address or port, set `server.addr`. The console webpage is served on that same address and port by default.

Two more listeners exist, and the server opens each only if you turn it on. One is the Prometheus metrics endpoint, whose default address is `localhost:9464`. The other is the listener for the egress gateway, an optional proxy between your sandboxes and the internet, which uses port 8410 on every interface.